**Check how a key was set up before scripting plugin reads**

A script that reads Claude Enterprise plugins or plugin marketplaces behaves differently depending on the Compliance Access Key behind it. If the key is confined to a single organization, that organization is all the Plugins API (within the Admin API) will show it. If the key has no home organization, each request has to state its target, and this holds for every read the key makes. The target goes in the `organization_id` query parameter.